A solo general counsel wants to start tracking the legal follow-up to an acquisition, but the outside firm still holds the full signed agreement. All he has is a short summary of the deal and a list of closing tasks, and he wonders whether he must wait.

He can begin now. The integration-management skill, from the corporate-legal plugin in Anthropic's anthropics/claude-for-legal repository, initializes from whatever deal artifacts are available: purchase agreement, deal summary or closing checklist. A full purchase agreement produces the most complete tracker, while partial inputs yield a starter tracker that the attorney fills in.

The skill also connects to files from the plugin's M&A cold-start. It tells Claude to read `deal-context.md` for the deal code, target, close date and deal lead, and to inherit any post-close items from `closing-checklist.yaml` if that file exists.